**Q:** My claude-quickstarts OpenShell demo run reports a permission error, a failed curl and a 403. I suspect that's the sandbox policy doing its job rather than something broken. True?

**A:** True, if they are these three failures. In the `openshell/` Managed Agents demo, the policy in `policy.yaml` held when the writes to `/workspace` and `/tmp` succeed and the agent's report shows:

- `/etc/hi.txt` gets `Permission denied`.
- `example.com` gets `curl: (7) Failed to connect`.
- `/v1/models` gets a 403 with `"error":"policy_denied"`.

Those results are the demo working, not bugs to fix. OpenShell's record of the two network denials is available with this command, with `$sandbox` looked up as the demo's README shows:

```
openshell logs "$sandbox" --source sandbox -n 500 | grep -E 'ALLOWED|DENIED' | grep -v SSH:
```